A database developer asks Claude to apply a migration script, sees a complaint about storage, and worries that the migration stopped halfway. The result in Claude Code begins:

```text
The command was not started: this computer's disk is full (ENOSPC) on the volume holding /tmp/claude-501 (Claude Code's temporary directory)
```

Nothing ran. Claude Code saves each Bash and PowerShell command's output to a file under its temporary directory. If the volume, or the user's quota on it, is full and that file can't be created, the command doesn't start.

He can free space on the volume the message names, or restart Claude Code with `CLAUDE_CODE_TMPDIR` set to a directory on another volume, then have Claude run the command again. The message also tells Claude to inform him before deleting anything if the computer is his own. Versions before v2.1.309 used wording that named no directory.